Before attaching a debug log to a bug report, the maintainer of a gardening-advice chatbot wonders exactly what has been hidden in it and what has been left readable. The log came from the Anthropic Terraform provider (`anthropics/anthropic`), run like this:

```bash
TF_LOG_PROVIDER=DEBUG terraform apply 2> provider.log
```

Within the logged API requests and responses, the provider redacts two categories of data. The first is the provider's own credentials. The second is every field that the provider's schema marks as sensitive.

A secret outside those two categories has no such protection. If a token ended up in a field that the schema doesn't mark as sensitive, or if an error message contains it, the value can still be in `provider.log`. The maintainer therefore searches the file for the project's secrets, checks the error messages closely, and attaches the log only after that review.